**Validation of `reply_mode` and the resulting error**

`reply_mode` must be an object with a known `type`, such as `{"type": "mention_only"}`. The Claude Tag API (beta, Claude Enterprise only) returns `400` for a plain string, an object without `type`, or an object whose `type` is unknown, on channels and workspaces alike. That response has no `error_code` in most cases. When the refused request also set the channel up, the code is `slack_channel_set_up_settings_refused`.